When an application needs Claude's tool calls to use names and inputs that match the definitions it supplied, the Claude API feature to reach for is strict tool use, switched on by setting `strict: true` on a tool definition. Availability is broad but has gaps. The property can't be set on an `mcp_toolset` entry, on either client toolset (`computer_toolset_20260801` for computer use, `browser_toolset_20260801` for browser use), or on the wait tool. Any other tool in the `tools` array, user-defined ones included, supports `strict`.